**How the Claude Dreams API splits a dream's token counts**

A dream's token consumption is reported as four separate int32 numbers. Three cover input: tokens written to the prompt cache (`cache_creation_input_tokens`), tokens read from it (`cache_read_input_tokens`), and tokens that did neither (`input_tokens`). The fourth, `output_tokens`, covers what the model generated. In the beta Claude Dreams API, where a dream is an asynchronous job that reorganizes a memory store using past sessions, all four numbers are found in the dream's `usage` object.